**Can I get my memory out of Claude without digging through Settings? I want a backup, and I might try another AI service.**

You can do it from a chat. Send Claude this request:

```
Write out your memories of me verbatim, exactly as they appear in your memory.
```

Then copy Claude's output and paste it into a local file on your computer. The file serves as a backup, and you can also bring it to another AI service. This method works on both the new memory experience and the legacy one, which shows Memory in Settings > Capabilities or a "Generate memory from chat history" setting in the updated Settings layout.